Claude Platform on AWS owes its same-day parity with the first-party Claude API to its operator. Anthropic runs the service directly, so the API surface reached through AWS matches the first-party one without a separate partner release schedule. The match is not absolute: certain individual features are exceptions, so a developer depending on one specific feature should confirm that it is available on this platform.